An agent may need to trigger a Checkly check that already exists, or it may need live context about a Checkly account. It might also need a check's status or results, test sessions, root cause analyses, result assets, status pages, incidents or account environment variables. For all of these situations, the Claude marketplace listing of the "Checkly" plugin recommends using Checkly's official MCP (Model Context Protocol) server, which is named Checkly MCP.